# Design Note: How Managed Settings Reach Running Claude Code Sessions

Managed settings are the Claude Code settings that an organization deploys to its developers, through `managed-settings.json`, MDM, or the claude.ai console. An administrator planning a policy change needs to know when it lands and what developers can layer on top.

**Timing.** Claude Code's live reload covers user, project, local, and managed settings, and most edits to a watched file apply without restarting. Delivery through MDM or the claude.ai console works differently: those settings reach a running session on a schedule rather than on save. Some admin-side keys are read only at session start; `requiredMinimumVersion` is one, so changing it waits for a restart. The keys `model`, `effortLevel`, and `modelSettings` are also read once, and developers change them mid-session with `/model` and `/effort`.

**Hooks.** Claude Code runs the `ConfigChange` hook when settings files are edited directly. It doesn't run that hook for managed settings arriving from MDM or the claude.ai console, so the hook won't signal those updates.

**Command-line overrides.** A developer can pass JSON with the `--settings` flag, inline or as a file path. Those values rank above the user, project, and local files and below managed settings. The flag can't set `Managed` or `Global config` keys, nor some user settings keys such as `prependPlugins`.

**Lifting the read block.** Deleting `permissions.blockReadsOutsideWorkingDirectories` during a session doesn't release the file tools from the block. It ends only after the key is gone from every settings file that sets it and each running session has been restarted.